A skill author who wants the skill's content to refer to the effort level currently in use has had a way to do so since Claude Code 2.1.120. The reference goes directly in the content of the skill, written as a dollar sign followed by a name in braces. The name is `CLAUDE_EFFORT`, so the full form is `${CLAUDE_EFFORT}`.